**We keep every refresh token we get from Sign in with Claude, one per login, assuming they all stay usable. Is that right?**

They don't all stay usable. In the Sign in with Claude beta, the sign-in connection records the lasting link between your app and a user, and a repeat sign-in treats it in one of two ways.

When the user signs in again with offline access, the permission that lets your app keep its access, the connection keeps its ID and takes the new scopes. That sign-in ends the earlier tokens, so store only the user's newest refresh token and overwrite the old one.

When the later sign-in has no offline access, nothing changes: the connection and its tokens stay as they were. These rules cover sign-ins that ask only for sign-in scopes.